A backend developer has a prototype agent that works on his laptop. To put it into production, he lists what is still missing: something to run the agent's loop, a place for its code to execute, a way to deal with passwords and tokens, and a record of what happened in each run.

Claude Managed Agents covers those four items. Anthropic describes it as a suite of composable APIs for building and deploying autonomous agents. It provides the agent harness, which calls Claude, and sandboxes, where the agent's code runs. It also provides credential handling and session history. Anthropic's stated purpose for these pieces is to get long-running agents into production.

The developer can use Managed Agents as a hosted service on the Claude Platform, host just the sandbox himself, or request the self-hosted version, in private beta as of November 12, 2026.